**We run IT for a company that uses Claude in Slack. What choices do we have for governing tool access now that members can bring their own connectors?**

Anthropic describes three options for admins of Claude Tag following the September 24, 2026 announcement of personal connectors, which are tools a member has connected to their own Claude account. First, you can provide access to a shared set of tools under an agent identity. Second, you can have channel members use only personal connectors, so that your existing role-based access applies. Third, you can decide tool by tool. One constraint bears on the choice: personal connectors don't run unattended, so scheduled routines use the connectors an admin attached to the channel.